# Briefing: questions developers ask about the Claude API's Plugin Marketplaces reference

The Plugin Marketplaces part of the Claude API deals with the marketplaces that Plugins live in. This briefing answers four questions about its endpoints and types.

**How is a single marketplace fetched?**
Get Plugin Marketplace retrieves one plugin marketplace by its ID. The request is a `GET`, and the ID takes the place of `{marketplace_id}` in the path:

```
GET /v1/organizations/plugin_marketplaces/{marketplace_id}
```

**Can a marketplace be tested from an uploaded file?**
Yes. Validate Plugin Marketplace Archive accepts the marketplace as a `.zip` of the marketplace directory and checks whether it would synchronize into claude.ai. The marketplace is neither connected nor stored by this check.

```
POST /v1/organizations/plugin_marketplaces/validate_archive
```

**Which object types are defined for validation?**
There are three. `PluginMarketplaceValidationPluginErrorObject` has "Error" in its name. The other two are `PluginMarketplaceValidationPluginWarning`, in the singular, and `PluginMarketplaceValidationPluginWarnings`, in the plural. They are separate types, so the trailing letter matters when reading or writing code against them.

**What values can `PluginMarketplaceSource` take?**
The type is one of five strings, all in lowercase:

1. `"directory"`
2. `"github"`
3. `"gitlab"`
4. `"manual"`
5. `"public_git"`

GitHub and GitLab each have a value that matches their name, and `"public_git"` is a separate value from both. It is also the only one of the five written with an underscore.